Before paying for the first full run of a newly built eval for a Claude app, check five things: how the task is designed, how the harness that runs the app is designed, whether the metrics are clean, how the grader is designed, and whether the eval could detect the change in question at all. The same five questions verify an eval that a team already has, and they act as build requirements while cases, runner and grader are being written. Together they form the eval health checklist.